`AnthropicRolesNameTheirPurpose` comes second in the trust policy of the ingest, read, maintenance, media-erasure and verify roles that Anthropic's Enterprise Frontier Safeguards (EFS) CloudFormation template creates for a customer-held S3 bucket. It permits `sts:SetSourceIdentity`, restricted to the values that the role lists. The verify role's version reads as follows, with `o-xxxxxxxxxx` standing in for Anthropic's AWS organization ID:

```yaml
- Sid: AnthropicRolesNameTheirPurpose
  Effect: Allow
  Principal: {"AWS": "arn:aws:iam::804820989669:root"}
  Action: sts:SetSourceIdentity
  Condition:
    StringEquals:
      aws:PrincipalOrgID: o-xxxxxxxxxx
      sts:SourceIdentity: [anthropic-efs-verify]
    ArnLike: {"aws:PrincipalArn": "arn:aws:iam::804820989669:role/anthropic-storage-broker-*"}
```